**Worked example: handling errors in a Claude Code digest**

Anthropic field marketer Adam Ward, writing on August 24, 2026, recommended habits for catching and fixing mistakes in work automated with Claude Code. This example applies three of them to a weekly briefing like the one Ward sends to sales reps.

**Before anyone else reads it.** Suppose a marketer has just built such a briefing. Because the output is shared with other people, Ward's advice is that the early runs should go to the marketer first, so that errors are caught before any colleague sees them.

**When a recipient reports a mistake.** Ward's own project supplies a case. A seller flagged that an engineering VP had been recommended for a workshop aimed at knowledge workers. The team responded with a rule: contact titles are now checked against an event's intended audience, and mismatches are dropped without comment. Ward says the briefing became useful at the point when recipients began sharing feedback and each correction became an explicit rule for Claude.

**When the rule is added.** A new rule changes the prompt document, so the marketer follows Ward's versioning advice and instructs Claude to save the update as a numbered version with a one-line note of what changed. For this correction, the note would say that titles are now checked against the event's audience. The numbered history gives the marketer a record of which prompt produced each past run.